# Briefing: Claude Desktop's Terminal under the `hipaa-default` mod

The `hipaa-default` mod in Claude Code holds the calls of mods and settings hooks to an administrator's denies. Claude Desktop's own `terminal` server receives specific treatment.

**How the call is read.** A `run_in_terminal` call from a mod, a hook or a watch is treated as the `Bash` line it types, run from the folder given in `cwd`. The line is compared with the denies that a mod's own `Bash` call meets at that start. No allow is counted, not even the sandbox's.

**Refused because a deny covers it.** Where a deny covers the line, the call is refused, with the same limits that a rule has in `Bash`. Under a deny on all of `Bash`, `open_terminal_tab` is refused as well.

**Refused as unread.** "Unread" means the call could not be matched against the denies. Where a deny names `Bash`, `PowerShell`, `Read` or `Edit`, the call is refused as unread on Windows, where the line cannot be parsed, and where a word is known only as the line runs. A deny that names `Read` or `Edit` adds three cases: the folder is not known (as with `tab_id`), the line contains `~` or `$`, or a path cannot be judged.

**The role of `--disallowedTools`.** At some Claude Desktop starts, a deny sent as `--disallowedTools` does not count as managed. There it holds a mod's own call where it holds the model's, and leaves a hook's call and a watch's poll alone. The Terminal is the exception, since its calls from hooks and watches are still checked against a mod's `Bash` denies. At such a start, an entry of `--disallowedTools` that names a path is matched and makes nothing unread.